The operations lead at an online tutoring company heard that the account levels behind its Claude-powered homework helper had been reorganized. His worry was simple: with fewer levels, might the company have been pushed down and left with less capacity just before a busy term? Anthropic's answer is no. On June 26, 2026, it raised Claude API rate limits and cut the usage tiers, the levels that determine those limits, to Start, Build, and Scale. According to Anthropic, most organizations move to a higher tier under the change, and "nobody ends up with lower limits than before." The word "most" matters: a move up isn't promised to every organization, while the assurance against lower limits covers all of them. He can confirm where the tutoring company landed by checking its tier and current limits in the Claude Console.